**Q: I'm nervous about my first family law interview. Does the default family intake in `/legal-clinic:client-intake` get into violence at home, or does it stick to custody and support?**

It asks about safety too. In Anthropic's legal-clinic plugin (anthropics/claude-for-legal), the default family list, used when the clinic provides no template, covers the relationship and what is at issue (custody, support, divorce, protection), the children's ages and current arrangement, safety, existing court orders, and any scheduled hearings.

The safety item covers violence, threats and fear. The skill says to handle it carefully and points to its cross-area flags, the cues for issues beyond the intake's starting area, where a partner's threatening behavior flags domestic violence, family law or a protective order.